**Seven record types with a get tool**

Quotes, jobs, invoices, and visits each have a get tool: `get_quote`, `get_job`, `get_invoice`, and `get_visit`. So do clients, properties, and requests, through `get_client`, `get_property`, and `get_request`. That makes seven get tools, one per record type. They appear in the tool list of the Jobber plugin, the Claude marketplace plugin that brings a user's Jobber business context into Claude.